**Q: Where does the tunnel client find its token and the proxy? I inherited a Claude Enterprise MCP tunnel on Docker Compose and I'm rebuilding the configs.**

Both are set in `config/tunnel-client.yaml`. The reference version looks like this, with `docs` and `search` standing in for your own route names:

```yaml
relay:
  tunnel_id: ${TUNNEL_ID}
  token_file: /etc/tunnel-client/connect-token
proxy:
  url: http://mcp-proxy:8080
  allow_non_loopback: true
drain_timeout: 60s
servers:
  - name: docs
  - name: search
```

The connect token is read from the path in `relay.token_file`. The client reaches the proxy at `http://mcp-proxy:8080`, with `allow_non_loopback: true` set, and `drain_timeout` is `60s`. Don't substitute your tunnel ID for `${TUNNEL_ID}`, which stays exactly as written. Once this file and `config/mcp-proxy.yaml` both exist, set their permissions:

```bash
chmod 644 config/*.yaml
```